`claude-sonnet-5-6` is the model ID for Claude Sonnet 5.6 on five of the six platforms that offer it: the Claude API, Microsoft Foundry, Claude Platform on AWS, Claude Models on Google Cloud (Google managed), and Claude Models on Google Cloud (Anthropic managed). Amazon Bedrock (bedrock-runtime) is the exception, where the same model is identified as `global.anthropic.claude-sonnet-5-6`.